Twenty cents per million tokens is the result on two different Claude models when input is read from the prompt cache: 2.5% of the $8 base input price on Claude Fable 5.2, and 5% of the $4 base input price on Claude Opus 5.6. Claude Sonnet 5.6 also uses 5%, which gives $0.10 on its $2 base, while Claude Haiku 5.5 uses the standard 10%. Among older models, Fable 5.1 shares the 2.5% figure, and Opus 5.5 and Sonnet 5.5 share 5%. This model-specific percentage is the prompt cache read rate.